# Decision Guide: Matching a Question to a Skill in Windsor.ai for Organic Traffic

The Windsor.ai for Organic Traffic plugin for Claude contains six skills: `google-analytics-4`, `google-business-profile`, `google-search-console`, `organic-traffic-get-started`, `organic-traffic-insights` and `seo-tools`. The subject of a question indicates which one applies.

**If the question concerns website or app analytics,** the relevant skill is `google-analytics-4`. It analyzes Google Analytics 4 (GA4) data such as sessions, users, new users, engagement and conversions/key events.

**If it concerns performance in organic Google Search,** `google-search-console` applies. Clicks, impressions, click-through rate (CTR) and average position are its measures.

**If it concerns a business location on Google,** look to `google-business-profile`. Its scope includes location views, clicks, calls, direction requests and search keywords. Reviews and ratings, local posts and photos, and confirmed changes belong to it too.

**If it concerns rankings, keywords, backlinks or competitors,** `seo-tools` is the match. It reads that data from Semrush, Ahrefs, SE Ranking and Serpstat through Windsor.ai. The same skill reads search performance from Bing Webmaster Tools and data from PageSpeed Insights.

**If it asks for a report, ranking, comparison or trend across several sources,** `organic-traffic-insights` fits. It handles organic search and website traffic across sources that include Google Search Console, GA4, Google Business Profile, Bing Webmaster Tools, PageSpeed Insights and Semrush.

**If nothing is connected yet,** begin with `organic-traffic-get-started`, the setup skill.